**`zoom` (Claude API computer toolset)**

In the Claude API beta Messages reference, `zoom` is a computer toolset tool that takes a screenshot of a rectangular region. Its input type is `BetaComputerZoomInput`, which has a `region` field: an array of exactly 4 numbers (minItems and maxItems are both 4) in the order (x0, y0, x1, y1). Those coordinates are in the full-screenshot space, not physical display pixels.

```json
{
  "region": [100, 200, 500, 400]
}
```